A target of 75-80% utilization leaves an individual contributor (IC) or specialist some unallocated time for reactive work and for growth. That range is the one assigned to the "IC / Specialist" role type in the utilization targets table of the `/capacity-plan` skill, which is part of the Operations plugin in Anthropic's knowledge-work-plugins GitHub repository.